Getting the clangd language server onto a Mac for C and C++ work in Claude Code takes two steps with Homebrew. First comes the package installation:

```bash
brew install llvm
```

After that, PATH is extended with the LLVM binary directory:

```bash
export PATH="/opt/homebrew/opt/llvm/bin:$PATH"
```

Both steps come from the macOS instructions in the README for clangd-lsp, Anthropic's clangd plugin in the `anthropics/claude-plugins-official` repository.